**I typed `claude -v` expecting verbose output like in other command-line tools, and Claude Code just printed a number. What happened?**

In Claude Code, `-v` is the short form of `--version`, which outputs the version number. That number is what you saw.

Verbose logging has its own flag, `--verbose`. It shows full turn-by-turn output and overrides the `viewMode` setting for the session:

```bash
claude --verbose
```

The two commands below are equivalent, and both report which version you have:

```bash
claude -v
claude --version
```